A review workflow in which items are approved or rejected is the purpose of the Document Critique template, which provides approve/reject actions. Knowledge mapping and educational tools are handled by another template, Concept Map. A user finds both among the six templates built into Playground, a plugin in the Claude marketplace whose output is a self-contained, interactive HTML file.